**Three kinds of request that Claude API version `2026-10-21` refuses**

The `anthropic-version` header selects a version of the Claude API. Moving it from `2023-06-01` to `2026-10-21` tightens what a request may contain. The new rules cover calls to the Messages API (`POST /v1/messages`), token counting requests, and every request inside a Message Batch that was created with `2026-10-21`. Two of the rules depend on the role of the message that holds a content block, and the third concerns request parameters.

The first rule is about `document` blocks. A document belongs in a `user` message, and one placed directly in an `assistant` message produces a 400 error. The word "directly" matters. When a document sits inside another block, as it does in a web fetch tool result that Claude returned, the API still accepts it.

The second rule runs in the opposite direction. A `text` block that carries a non-empty `citations` array is refused with a 400 error in a `user` message, and this includes text blocks inside a `search_result` block. The fix is to remove `citations` from those blocks. The same array remains valid on `text` blocks in `assistant` messages, so Claude's earlier cited replies can be sent back. The setting `"citations": {"enabled": true}` on documents and search results also remains valid.

The third rule removes the sampling parameters `temperature`, `top_p` and `top_k`. Sending any of them returns a 400 error, and the value makes no difference: even the parameter's own default is rejected. All three have to be deleted from requests. The latest major versions of the SDKs and of the `ant` CLI no longer have them at all.